Deciding whether a tool call needs a confirmation is a single equality test for a Java program streaming a Claude Managed Agents session. The program builds the expected value once, outside its loop, and tests every tool-use event against it. Because the comparison is between `Optional` values, the constant is wrapped first. The constant is `ASK`, from `BetaManagedAgentsAgentEvaluatedPermission` in `com.anthropic.models.beta.sessions.events` of the Anthropic Java SDK's beta API.

```java
var ask = Optional.of(BetaManagedAgentsAgentEvaluatedPermission.ASK);

if (event.isAgentMcpToolUse()) {
    var call = event.asAgentMcpToolUse();
    if (call.evaluatedPermission().equals(ask)) {
        // paused: send an allow or deny confirmation for call.id()
    }
}
```